Halfway through a cleanup job, Andre's laptop lost its connection. He is a systems administrator at a retail chain, and the job was detaching workspaces from a federation rule. He cannot tell whether the last removal went through, and he asks whether he can send it again.

He can. In the Claude API, removing a workspace from a federation rule is idempotent, meaning that repeating the same request leaves the same result as sending it once. The request is:

```
DELETE /v1/organizations/federation_rules/{federation_rule_id}/workspaces/{workspace_id}
```

In the response, a `WorkspaceRemoveResponse` object, the `workspace_id` field is the tagged ID of the workspace named in the delete request, so Andre can match each response to the request he sent. His repeated call still needs an OAuth access token with the `org:admin` scope, since Admin API keys are not accepted.